**Telling an MCP server that the client supports MCP Apps**

Oskar builds a chat client for a travel agency and has added support for an optional Model Context Protocol (MCP) add-on that involves HTML content. Servers have no way of knowing that his client supports it, and he was about to invent a custom header to tell them.

The add-on is the MCP Apps extension, identified as `io.modelcontextprotocol/ui`. In MCP revision `2026-07-28`, a client advertises it in the client capabilities inside `_meta`, the per-request metadata field:

```json
{
  "_meta": {
    "io.modelcontextprotocol/clientCapabilities": {
      "extensions": {
        "io.modelcontextprotocol/ui": {
          "mimeTypes": ["text/html;profile=mcp-app"]
        }
      }
    }
  }
}
```

The `extensions` map takes the identifier as the key and the settings object, here `mimeTypes`, as the value. If a server lacks the extension, Oskar's client MUST revert to core protocol behavior or reject the request with an appropriate error.